**Q: So I've got a Claude project humming along, but the cloud threads need a tool that isn't there when they start. How do I get it installed for them?**

Add a setup script to the cloud environment. Cloud threads are the Claude Code cloud sessions that Claude starts for a project's tasks, and a setup script in their environment is how you install tools for them.

If you then see "Setup script failed", fix the script in the environment and ask Claude in the project conversation to run the task in a new thread, so that the script runs again. Projects are in public beta on Pro, Max, Ultra, Team, and Enterprise plans.